An events-catering business drafts quotes with Claude from a Ruby app and wants its bookkeeper emailed when requests fail over billing or payment details. The Claude API returns 402 `billing_error` for that, and 402 has no dedicated error class in the Ruby SDK. Rescue the class for every error response and compare the number:

```ruby
rescue Anthropic::Errors::APIStatusError => e
  if e.status == 402
    # email the bookkeeper
  end
```

Any status without its own type is handled this way. Java catches `AnthropicServiceException` and compares `statusCode()`. PHP catches `APIStatusException` and compares `status`. Rust compares `error.status()` when the status has no `ApiErrorKind` variant. In Ruby, Java, and PHP, narrower classes go ahead of the broad one.